Every Friday, an operations analyst at a logistics company updates a spreadsheet of which managers can run usage reports for which teams. She builds it by asking the admins what they changed that week, and it drifts out of date.

She can read those changes from the Claude Compliance API instead. `GET /v1/compliance/activities` returns a `claude_insights_resource_access_updated` activity whenever a member's delegated Smart Reports scope changes, meaning what that member may run Smart Reports (aggregate usage analyses) on. For scopes defined by directory groups, two optional string arrays carry the difference: `added_scim_group_ids` lists the groups this change added to the member's scope, and `removed_scim_group_ids` lists the groups it removed. Her script applies both arrays to the row for the member in `account_id`. Because both fields are optional, it should cope with either being absent, and it keeps paging until `has_more` is `false`.